Users who type `/routines` in Claude Code can keep doing so after version 2.1.332, since that command still works. What changed is the language on screen. Where `/schedule`, permission prompts and `/loop`'s cloud offer previously said "routine" or "cloud schedule", they now use a single term instead: "cloud scheduled task".